**Which HTTP header links a Claude API request to my application's trace, and can it also switch spans off?**

The header is W3C `traceparent`. By default, the OpenTelemetry spans that the Claude API emits are in their own traces. The API reads each request's trace context from `traceparent`, so a request that carries your current span's context gets its API spans nested under your span.

It can suppress spans too. The header contains a sampled flag, and when that flag is off, the API doesn't emit the span for that request or any of the spans under it.